Priya leads a small tools team and has been asked where the authoritative list of public Model Context Protocol (MCP) servers lives. So far she has collected links from blog posts in a spreadsheet and wants something with official standing. The answer is the MCP Registry, the official centralized metadata repository for publicly accessible MCP servers. Major trusted contributors to the MCP ecosystem back it, among them Anthropic, GitHub, PulseMCP and Microsoft.

She should plan around one caveat: the MCP Registry is currently in preview. Breaking changes or data resets may happen before general availability, so anything her team builds on it needs to tolerate both. When she runs into a problem, the place to report it is github.com/modelcontextprotocol/registry/issues.